`store.backend` sets the upper bounds for three dynamic workflow limits on a self-hosted Claude Managed Agents server. Under `postgres`, `workflows.max_agents_per_run` accepts up to `10000`, while `workflows.max_live_threads_per_run` and `workflows.max_live_threads` accept up to `2000`. Under `memory`, the first stops at `2000` and the other two stop at `128`. The lowest allowed value is `1` for all three keys on either backend.